`AnthropicPermissionDeniedException` seemed like a safe guess to a developer adding Claude-written quest hints to a C# escape-room app. Her teammate's Python prototype caught `PermissionDeniedError` whenever the Claude API refused an action, and she assumed C# just added a prefix and changed the suffix.

The refusal is HTTP 403, meaning the request is not allowed for this credential. Five Anthropic SDKs name it with "PermissionDenied": Python, TypeScript and Ruby raise `PermissionDeniedError`, and Java and PHP raise `PermissionDeniedException`. The C# SDK picks another word and calls it `AnthropicForbiddenException`.

```csharp
try
{
    // call the Claude API
}
catch (AnthropicForbiddenException e)   // 403
{
    // report that this credential is not allowed to do this
}
```

A 403 is not retryable, so this clause should report the problem instead of resending the same call.